The HireOtto Marketing Skills plugin, available in the Claude marketplace, lets its users review five things: campaign performance, budget pacing, account health, organic rankings and conversion tracking. These reviews draw on live authorized data, which reaches the plugin through MCP connectors that HireOtto hosts.